A customer-support platform moved a workspace onto its own Amazon S3 bucket so that its staff handle safety reviews. Twenty minutes later test files are arriving, and an engineer assumes Anthropic's reviewers are already out of the loop.

The review setting has its own timing. Customer-owned storage keeps Sealed Safety Data in your bucket under Enterprise Frontier Safeguards (EFS, in beta), and EFS needs Anthropic Human Review off. If the change also turns off Anthropic Human Review, that can take up to 2 hours. Until then, Anthropic's review team might still review the workspace's data.

For a workspace with no earlier bucket, the storage change usually takes effect within 10 minutes, though it can take longer. Objects in the bucket can therefore appear before review has ended. In the Claude Console, saving the bucket selection turns review off. In the Admin API, the request must set `inference_data_privacy.human_review` to type `disabled`.